A print shop's proofing screen should add a row the moment a new helper agent begins on a poster. Some helpers are started directly by the lead agent; others are launched in bulk by a program the lead agent wrote, and the shop wants those rows grouped together.

In Claude Managed Agents (beta), each helper works in a session thread, and the primary stream at `/v1/sessions/{session_id}/events/stream` announces a new one with `session.thread_created`. The event includes `session_thread_id` and `agent_name`. The ID makes the better row key, because the primary thread's agent can call several copies of one subagent, producing multiple threads for the same agent.

The bulk case is a workflow run, in which the server runs a program written by the primary thread's agent. For a run's thread, `session.thread_created` also carries the run's `workflow_run_id`, which is the value to group rows by.